The default value of `allowed_callers` changes with the version of Claude's web search and web fetch tools. The field states how a tool may be called: by Claude directly (`"direct"`), from inside a code execution container (for example `"code_execution_20260120"`), or by both routes. Versions earlier than `_20260209` default to `["direct"]`. The `_20260209` versions default to the code execution caller alone.